A warehouse-operations agent on Claude Sonnet 4.5 loses its "reorder stock" function once an order is placed, because the code deletes it from the list. The agent also discards old lookup results during long sessions. The team is migrating it to Claude Sonnet 5.6.

From any starting model, use `tool_removal` blocks to remove tools mid-conversation on Claude Sonnet 5.6, and test agents that clear tool results. Both steps apply here.

Code from Claude Sonnet 4.5, Claude Sonnet 4, or Claude Haiku 4.5 has two more. Check how you parse tool input, and remove beta headers that Claude Sonnet 5.6 doesn't need, such as these:

```text
context-1m-2025-08-07
interleaved-thinking-2025-05-14
```

If the agent sends `fine-grained-tool-streaming-2025-05-14`, replace it with `eager_input_streaming: true` on each user-defined tool that needs it.